**IAM roles and Anthropic's access to an EFS bucket**

The bucket's IAM roles are what you remove to end Anthropic's access to a customer-owned Amazon S3 bucket used with Enterprise Frontier Safeguards (EFS, in beta). Remove them with the tool that created them, whether that was CloudFormation, Terraform or your own tooling. With your own tooling, delete that bucket's IAM roles yourself. This is the last step when you stop using a bucket.